The follow-up email example in Tribe AI's Brand Voice plugin for Claude Cowork applies the principle "Add new value each touch", which rules out empty follow-ups. Its generic draft opens with "Just following up on my previous email." The enforced version, written for a fictional B2B SaaS company, brings new material instead: it announces a Q4 benchmark report on enterprise sales velocity and lists three insights from it. The annotation ties this benchmark data to the Data-driven voice attribute.